Skipping the wait for a 5-minute poller takes one extra GitHub CLI command. Once an issue has been opened with `gh issue create`, a rocket reaction marks it for the agent, and a manual workflow run starts the work at once:

```bash
gh api repos/KBB99/riv2025-long-horizon-coding-agent-demo/issues/ISSUE_NUM/reactions -f content=rocket
gh workflow run "Agent Builder" --repo KBB99/riv2025-long-horizon-coding-agent-demo -f issue_number=ISSUE_NUM
```

`ISSUE_NUM` stands for the new issue's number. This is how CLAUDE.md in Anthropic's archived riv2025-long-horizon-coding-agent-demo launches its coding agent through the "Agent Builder" workflow.